**Checking a valuation skill with inputs and named deliverables**

One way to test a financial modeling skill for Claude is to state the inputs and list each part of the workbook you expect. The five parts could be revenue projections, free cash flow calculations, terminal value, an enterprise-value-to-equity-value bridge, and a sensitivity table varying WACC and terminal growth. The inputs would be past financials, forward projections, and market assumptions covering WACC, tax rate, net debt and shares outstanding. That is how the Claude Cookbook notebook "Building custom Skills for Claude", published October 15, 2025, asks for an Excel discounted cash flow model when it tests its Financial Modeling Suite custom skill.